**Will parallel runs overwrite each other's output?**

*I plan to start ten Claude Managed Agents sessions at once against one cloud environment, and each writes `results.csv`.*

They won't collide. An environment in Claude Managed Agents (beta) only describes the sandbox configuration. Each session that references it receives a separate sandbox instance, a fresh Linux container, so every run has its own `results.csv`. In the Python SDK you can repeat this call with the same environment ID:

```python
session = client.beta.sessions.create(
    agent=agent.id,
    environment_id=environment.id,
)
```

The isolation also works against you if you were hoping to pass data along. Sessions do not share filesystem state, so a file written in one session's sandbox is not visible in another's, even though both use the same environment.